**Questions and answers: securing agents through Claude Compliance API partners**

*What is the Claude Compliance API?*
It is the interface that security and compliance platforms use to monitor Claude activity. Claude Enterprise plans and Claude Platform customers can use it. Conversation content, meaning prompts and model responses, is not available for Claude Platform.

*Which partner decides whether an agent action is allowed as it happens?*
Reva.ai provides runtime authorization for Claude Code and Claude Enterprise agents. Policy is evaluated at the moment of action through pre-tool hooks and Inference Hooks. Reva also compares each request with the agent's purpose and normal patterns, which catches drift and misuse that permission checks alone miss.

*Which partner spans Claude Code, Cowork, and Office Agents?*
Pluto Security gives real-time visibility and enforcement across all three. It monitors agent activity, spots risks like prompt injection and sensitive-data exposure, and identifies malicious ecosystem components. Its policies apply to agent actions, MCPs (Model Context Protocol connections), connectors, and tool usage.

*Which one checks chats for OWASP violations?*
Radware Agentic AI Protection inspects Claude Enterprise chat interactions for OWASP LLM and agentic AI violations, for sensitive-data exposure, and for other agentic security threats. Security teams use the findings to evaluate posture across agents and tools and to prioritize risk.

*Is there an integration focused on the software supply chain?*
Safeguard monitors Claude usage as part of AI-native software supply chain security. It surfaces vulnerabilities and risks and offers AI-driven remediation across the lifecycle.